**Sending pictures to Claude for analysis**

Some tasks start from an image, such as a screenshot of an error dialog that a developer wants explained. Claude can take an image sent to it, read what it contains and analyze it. On Claude Platform this capability is named vision. PDF documents have their own feature, PDF support, which covers the text, pictures, charts and tables in a PDF.